**I prefer env vars to config files. Since variables override the YAML anyway, can I move all my self-hosted Claude Managed Agents settings into `.env` on Docker Compose?**

Avoid that. A variable does override the settings file, but in the Compose stack you shouldn't set a variable for a setting that belongs in `compose.config.yaml` unless the documentation tells you to.

The risk is downtime. If the settings file depends on the setting you've given a variable for, `docker compose up` can fail and leave the server down.

Keep ordinary settings in `compose.config.yaml`. Use `.env`, together with the `environment:` list of the `cma-server` service in `docker-compose.yml`, for credentials and for the cases where a variable is explicitly called for.